Chrome, Firefox, Safari and Edge are the four browsers in which the Canopy project management app is meant to be tested. Alongside that check, data persistence through Lambda and DynamoDB gets API integration tests, whole workflows are exercised with either Cypress or Playwright and each such scenario is tried by hand, key UI components are tested with Testing Library, and the filter parser, date utilities and calculations receive unit tests. Together these make up the testing strategy written into the Canopy build plan in Anthropic's archived riv2025-long-horizon-coding-agent-demo repository.